Kwame runs support for a language exchange app. Users report that the microphone icon is sometimes wrong, and he asks the developer how the app can follow a user's own sound connection reliably.

The answer in the Zoom Video SDK for Web is `current-audio-change`, which fires when the local audio state changes. Its `action` takes four values: `join` (joined audio, by computer or phone), `leave` (left audio), `muted` and `unmuted`. Two fields are optional. `type` is `'computer'` or `'phone'`, and `source` is a `MutedSource` or `LeaveAudioSource` value.

```typescript
client.on('current-audio-change', (payload: {
  action: 'join' | 'leave' | 'muted' | 'unmuted';
  type?: 'computer' | 'phone';
  source?: MutedSource | LeaveAudioSource;
}) => {});
```

The developer updates the icon from `action` on every event and reads `type` and `source` only when they are present.